**Q: I thought Claude Managed Agents only reported usage per session. How would I tell what each delegated task cost?**

Usage is also reported per thread. Every session thread carries a typed cumulative `usage`, while `session.usage` is the whole-team total. Thread-level `usage` attributes spend to each delegation, and you can feed it into production telemetry. With the Python SDK's beta API (`BETAS` is your list of beta flags):

```python
threads = list(client.beta.sessions.threads.list(session_id, betas=BETAS))
for t in threads:
    role = "orchestrator" if t.parent_thread_id is None else "worker"
    print(role, float(t.usage.list_cost.amount) / 100)
```

The primary thread, whose `parent_thread_id` is `None`, is the orchestrator, and child threads are workers. `list_cost` is the token cost at public list rates, computed server-side, and its `amount` is an integer string in cents.